Matteo Thomas looks after a low-level compression library. It has few visible fans and few outside contributors, yet a great deal of software sits on top of it. He recently saw that the repository has an OpenSSF criticality score of 0.46 and wonders whether that number helps him with Anthropic's offer to open-source maintainers.

It does. The Claude for Open Source Program, which gives 6 months of free Claude Max 20x, lists critical infrastructure as one of the categories that should apply. The condition is that any repo you maintain has an OpenSSF criticality score of 0.4 or above.

Because the rule says any repo, Matteo needs only one repository at or over 0.4. His library's 0.46 meets the threshold, so he can apply on that basis.